**We rolled back to our old CA. Should the abandoned one be on the tunnel check list?**

*Last month we tried a new certificate authority on our Claude Enterprise MCP tunnel, then went back to the previous one. For the check of certificates and tokens, I was going to list only the old CA, since that's what we're officially on.*

Include the new CA's fingerprint too if any proxy might still serve a certificate from it. Think about proxies on added hosts as well as the first host. The list you hand to the Owner is meant to cover every CA that a proxy might still serve, and the Owner compares it with **Certificates** on the tunnel's page. Revoking a CA makes requests fail immediately on any install still using it.